`/ship` is a command in Claude Code that helps get a code change ready to merge. When you type it, Claude Code opens a pull request for your change if your branch doesn't already have one. Claude then reviews the change and works on two kinds of follow-up: feedback on the pull request and checks that fail. The command helps with that preparation, while the merge itself stays with you.